**Q: I assumed that once a Claude Managed Agents session goes idle, its Kubernetes sandbox is cleaned up and the disk is freed. Our cluster still has lots of volumes around, though. Why?**

Idling stops the worker, not the storage. With the `cma-sandboxes` Helm chart, the sandbox's worker stops 30 minutes after the session goes idle by default (`sandbox.idleTimeout`). The `/workspace` volume survives that idle suspend and is deleted only together with the sandbox.

A suspended sandbox therefore holds its disk until one of two things happens: the session ends, or the dispatcher deletes the sandbox after `dispatcher.retentionDays` idle days. That setting defaults to 0, which turns the deletion off. To have the dispatcher reclaim disks from long-idle sessions, set `dispatcher.retentionDays` to the number of idle days you want.